To predict how many tokens get discounted when a refused Claude request is retried elsewhere, start from the prompt as the second model counts it. Then cap the result at the number of tokens that the refused request read from cache. The outcome may be nothing at all, even with a token that was redeemed, such as when the second model has the prompt cached already. These are the sizing rules of fallback credit, which is in beta on Claude Platform.